**Q: My plugin and the one it depends on live in the same parent directory. Typing `--plugin-dir` twice every time I start Claude Code is getting old. Is there a shorter way?**

Yes, on Claude Code v2.1.265 or later. Point a single `--plugin-dir` at the parent folder that holds both plugins. For a folder named `./plugins`, that looks like:

```bash
claude --plugin-dir ./plugins
```

The condition is that the parent folder isn't a plugin itself. When it isn't, Claude Code loads it as a folder of plugins, and the local dependency satisfies your plugin's dependency entry. On a release older than v2.1.265, keep passing each plugin's directory with its own flag, as in `claude --plugin-dir ./my-dependency --plugin-dir ./my-plugin`.